**Q: When I create an agent in Claude Managed Agents, what can I put in its config, and which parts can't I skip?**

A: An agent in Claude Managed Agents is a reusable, versioned config with nine fields. Two are required: `name` and `model`. The other seven are optional: `system` (the system prompt), `tools`, `mcp_servers`, `skills`, `multiagent`, `description` and `metadata`. The `model` field accepts any Claude 4.5-family or later model and can be given as a plain string such as `"claude-opus-5-5"`. An agent with only a name and a model therefore meets the requirements for these fields.